**Q: If I pass an empty array for `settingSources` in the Agent SDK, does that mean absolutely nothing loads?**

Not quite. `settingSources: []` does go further than `["user"]`. The `["user"]` value skips the working directory's settings, hooks, and `.mcp.json` servers, and the empty list also skips the user-level hooks and MCP servers of the account that runs the process. Some inputs still load regardless, such as managed policy settings, because `settingSources` doesn't control them. In the Python SDK, where the option is `setting_sources`, an empty list takes effect only from a certain release onward, so check your version before relying on it. Claude can also still act in the directory and read its files.